**Locating `reference_id`, `country` and `cyber` in a user profile**

Values like `"reference_id": "user_12345"` and `"country": "US"` are not top-level fields in the sample profile from the Claude API's List User Profiles endpoint (`GET /v1/user_profiles`). They sit beside `account_status`, `email_hash`, `entity_type`, `name_hash` and `onboarded_at` inside `external_user_details`. Likewise, the `cyber` entry, with its `requirements`, `status` and `tiers`, and the `efs` entry are found one level down, inside the profile's `programs` object.